**The `agent` parameter of Create Deployment**

`agent` identifies the agent to deploy in a `POST /v1/deployments` request, part of the Claude API's beta Managed Agents. It accepts two forms. The short form is the agent ID as a string, which pins the latest version of that agent. The longer form is an `agent` object that specifies both the id and the version. In either form, the agent has to exist and must not be archived.

```json
"agent": "AGENT_ID"
```